Customers of a no-code automation builder type a Claude model name into a settings field. Typos surface only when a workflow fails at run time, and the audit log records whatever shorthand name the customer entered, not the exact model behind it.

The Models API in the Claude API covers both problems. It does three things: query the available models, validate model IDs, and resolve model aliases to their canonical model IDs. An alias is an alternative name that points to a specific model, and the canonical ID is that model's exact identifier. The builder can validate the entered ID when the customer saves the setting, then resolve any alias and store the canonical ID in the log. The Models API became available without a beta header on December 17, 2024, so these calls need no such header.